**Turn-scoped system messages (Claude API beta)**

Turn-scoped system messages are a Claude API beta that Anthropic announced on September 1, 2026. A developer sets `clear_at` to `next_user_message` on a system message. That message then renders for the current turn only, and afterward it stays in the conversation history at no token cost. The feature is one of three betas introduced that day to give long conversations more control.

The field and its value:

```
clear_at: next_user_message
```